**Q: I thought the Code tab on third-party deployments of Claude Desktop was missing things like the Files panel. Is it still behind the standard app on that?**

That gap closed for the Files panel and several other features on 2026-08-25. Claude Desktop v1.37937.0 brought these Code tab features, which the standard app already had, to third-party (3P) deployments:

- the Files panel, including Show in Files
- emoji autocomplete in the composer
- inline prompt suggestions in the composer
- interactive MCP app widgets in the conversation
- the ability to let Claude read output from the integrated terminal panel

If your 3P install lacks them, check whether it is running a version older than v1.37937.0.